`anthropic-beta`, an HTTP request header, turns on Claude beta features on the Claude API, Claude Platform on AWS, Microsoft Foundry, Google Cloud and Claude in Amazon Bedrock (`bedrock-mantle` endpoints). Several names share one header, separated by commas:

```
anthropic-beta: thinking-binding-controls-2026-08-01,compact-2026-09-04
```

One header matters because Google Cloud reads a single `anthropic-beta` header and ignores the others. A beta keeps its name on every platform that accepts it, though some platforms do not accept some betas. Amazon Bedrock's InvokeModel API is the exception to the header method and reads the names from the request body.